A public link to a Claude chat (available on Free, Pro, Max, and Ultra plans) shares a snapshot, meaning the conversation as it stood at the moment of sharing. It is not a live view. When the user keeps chatting with Claude afterward, those later messages stay private and don't appear to people holding the link, unless the user updates the snapshot.